A team moves its agent from one Claude API model with preserved thinking to another, say Claude Fable 5.1 to Sonnet 5.5, and assumes that edited history is handled as before. That assumption is unsafe when the request names no mismatch policy, because what happens by default depends on the model and on the surface. The check that binds thinking blocks to their original conversation might only be noted, with no enforcement. The missing piece is `prefix_mismatch_behavior`: give it `"drop_block"` or `"error"` under its header and never leave it blank.